**Letting one Apple Events tool work in Claude Code on macOS**

Sometimes only a single tool, such as `open`, needs Apple Events, which the Claude Code sandbox on macOS blocks by default. You can leave `sandbox.allowAppleEvents` at `false` and move that one tool out of the sandbox. Before doing so, note that `open`, once excluded, is free to start any app or file, even something Claude itself created. The exemption is a command pattern like `open *`, added to the `excludedCommands` setting.